Switching a tool-using agent from Claude Sonnet 4.6 to Claude Opus 4.6 can make thinking between tool calls disappear if the requests set a fixed budget. The budget itself keeps working, as a deprecated option on both models. The difference is the beta: it produces interleaving on Sonnet 4.6, in a deprecated use, and has no effect on Opus 4.6. Adaptive thinking is the way forward, since both models support it along with effort. The beta is `interleaved-thinking-2025-05-14`, and the fixed-budget setting is extended thinking.